A Nissan Leaf owner chatting with an insurance bot might ask whether the charger at home is covered. In Anthropic's Acme Insurance example, a Python chatbot on the Claude API, the prompt contains the relevant facts. One block of static text explains that electric car insurance comes with extras on top of the standard coverages, among them "Safeguarding expensive battery systems" and "Covering home charging equipment". That block is wrapped in `<static_context>` tags and assigned to the constant `STATIC_ELECTRIC_CAR_INSURANCE`.